**Why the `--url` flag says `localhost` and not a service name**

Two separate containers act as network neighbors on `localhost` in the reference compose file for Claude Platform MCP tunnels, currently in research preview. The `cloudflared` container receives `TUNNEL_TOKEN` and runs `tunnel --no-autoupdate run --url http://localhost:8080`, while the proxy lives in a different service named `mcp-proxy`. Port 8080 on `localhost` still leads to the proxy because both containers occupy the proxy's network namespace. The setting on `cloudflared` that arranges this sharing is `network_mode: "service:mcp-proxy"`.